**First time publishing to the MCP Registry. Do I really need a version number on my server, and where does it go?**

Yes. A server published to the MCP Registry, which is in preview, MUST define a version string. It belongs in the top-level `version` field of `server.json`, the file that describes your server, next to `$schema`, `name`, `title`, `description` and `packages`. In this example the server version is `1.0.0`, and the npm package entry has a `version` field of its own:

```json
{
  "$schema": "https://static.modelcontextprotocol.io/schemas/2025-12-11/server.schema.json",
  "name": "io.github.username/email-integration-mcp",
  "title": "Email Integration",
  "description": "Send emails and manage email accounts",
  "version": "1.0.0",
  "packages": [
    {
      "registryType": "npm",
      "identifier": "@username/email-integration-mcp",
      "version": "1.0.0",
      "transport": {
        "type": "stdio"
      }
    }
  ]
}
```